Who should update an agent's definition, and who should start its sessions? Claude Managed Agents guidance assigns these jobs to different owners. Starting sessions with a saved agent ID is the application's job, for example Python code built on the `anthropic` SDK; this side is called the data plane. Creating and updating the agents and environments themselves is the control plane, and the recommended owner for it is the `ant` CLI.